**Less code or full protocol control for Zoom RTMS**

Developers who want automatic reconnection, less code and WebSocket complexity handled for them are describing the SDK route into Zoom Realtime Media Streams (RTMS), which suits most use cases. Those with custom requirements who need full control of the protocol are describing the manual WebSocket route, and they accept more code and do-it-yourself reconnection in exchange. This trade-off comes from the Zoom Plugin's zoom-rtms skill in the anthropics/knowledge-work-plugins repository, which compares `examples/sdk-quickstart.md` with `examples/manual-websocket.md` under the heading "SDK vs Manual (DECISION POINT)".